**Top-level `cache_control` on a Messages call**

`cache_control={"type": "ephemeral"}` can be passed as a top-level parameter of the Messages create call in the Anthropic Python SDK, alongside `model` and `messages`. The agent in the Claude Cookbook cost optimization guide (August 9, 2026) uses it this way to turn on prompt caching for a request. Prompt caching reuses tokens on subsequent turns instead of reprocessing them.

```python
r = client.messages.create(
    model=model,
    max_tokens=4096,
    system=system,
    tools=TOOLS,
    messages=messages,
    cache_control={"type": "ephemeral"},
)
```